A freelance front-end developer has downloaded a workshop repository and wants the sample todo app open in her browser. She needs the commands, the address, and the location of the dashboard.

For phase 3 of Anthropic's How We Claude Code workshop, she starts in the `how-we-claude-code/` folder of the anthropics/cwc-workshops repository and runs three commands:

```sh
cd phase-3-verify
bun install
bun run dev
```

The first command moves into the project folder, the second installs it, and the third serves the Vite + React app on http://localhost:5199. The dashboard is at the path `/verify` on that address. These steps apply to phase 3 only, since it is the fully built artifact. Phases 1 and 2 ship as `PROMPT.MD` files, which users run as prompts.